# Briefing: Anthropic's HR Plugin

**What it is.** The HR Plugin is a people operations plugin among Anthropic's own plugins in the `anthropics/knowledge-work-plugins` GitHub repository, where it is named `human-resources`. It helps with five areas: recruiting, onboarding, performance management, policy guidance and compensation analysis.

**Where it runs.** Anthropic designed it primarily for Cowork, the company's agentic desktop application. Claude Code can use it too.

**What the user invokes.** Six slash commands act as explicit workflows:

1. `/draft-offer`
2. `/onboarding`
3. `/performance-review`
4. `/policy-lookup`
5. `/comp-analysis`
6. `/people-report`

**What Claude applies without being asked.** Six skills hold domain knowledge that comes into use automatically when it is relevant: `interview-prep`, `people-analytics`, `org-planning`, `compensation-benchmarking`, `employee-handbook` and `recruiting-pipeline`.

**One command up close.** A team preparing for review season would type:

```
/performance-review
```

The command structures the review and supplies templates for self-assessments, manager reviews and calibration. Beyond the templates, it helps organize feedback to be specific, actionable and fair.

**How to get it.** Installation takes two terminal commands, run in this order. The first adds the repository as a plugin marketplace, and the second installs `human-resources` from that marketplace.

```bash
claude plugin marketplace add anthropics/knowledge-work-plugins
claude plugin install human-resources@knowledge-work-plugins
```